**Q: What changes for a `self_hosted` Claude Managed Agents environment if we move it to Claude Platform on AWS?**

Two things, and both are worth checking before you migrate.

Authentication is the first. A self-hosted worker is your own process that executes the agent's tools in place of Anthropic's cloud container. On Claude Platform on AWS, that worker authenticates with IAM instead of an environment key, so any setup step that provisions or passes an environment key doesn't carry over.

Memory stores are the second. Sessions there cannot attach them. If your current self-hosted design attaches a memory store to its sessions, that part has to be redesigned or dropped for the move.